**Q: How should years, dollar amounts and negatives look in a financial model under the xlsx skill in claude-agent-sdk-demos?**

The `xlsx` skill in Anthropic's Excel demo has a required format rule for each of the three:

- **Years** are formatted as text strings, so a column header reads "2024" and not "2,024".
- **Currency** uses the `$#,##0` format, and units must always be specified in headers, as in "Revenue ($mm)".
- **Negative numbers** go in parentheses: (123) rather than -123.

These rules belong to the skill's number formatting standards for financial models. When Claude is updating an existing template, that template's conventions override them.